Typography is meant to become part of the artwork, so in an abstract piece the font is brought onto the canvas rather than typeset digitally. For typefaces, Claude is pointed to the `./canvas-fonts` directory, told to use different fonts whenever it writes text, and told to download any fonts the work needs. These directions belong to canvas-design, the skill for posters and static art in Anthropic's anthropics/skills repository.